**I already have a custom tool called `computer`**

*Our app defines its own tool named `computer` for looking up hardware inventory. Now we'd like to add Anthropic's computer use toolset to the same requests. Any clash?*

Yes. A Claude API request that declares `computer_toolset_20260801` can't also declare another tool named `computer`, so your inventory tool needs a different name in those requests. The same restriction covers the earlier tool version: a `computer_20251124` entry and a `computer_toolset_20260801` entry can't appear in one request.

Sharing a name with one of the toolset's member tools, such as `type` or `wait`, is a different case and is possible. Computer actions carry `"toolset_name": "computer"` on their `tool_use` blocks, so dispatch on the pair of `toolset_name` and `name`.